# Troubleshooting: A Claude Enterprise Member's Usage Has Stopped

**Applies to:** Claude Enterprise organizations on usage-based billing. Changing spend controls requires the Owner or Primary Owner role.

**Is everyone stopped, or only some members?**
When usage stops across the whole organization, check the organization spend limit, which caps total spending. Alerts are sent at 75% and 90% of that cap. Usage resumes after you raise the limit or when the next billing period begins.

**One member is stopped. Which limit counts?**
Look for an individual spend limit first, because it applies ahead of a group spend limit. If the member has none, look at their group's limit. The Usage page shows who is blocked by a spend limit right now and who is near one.

**The member still has room under their own limit.**
Check pooled group budgets. A pooled budget is a single monthly amount shared by a group, and a member's usage counts against it as well as against their own limit. Either condition stops the member: their own limit running out, or every pooled budget they can use running out.

**The member has no limit of their own.**
Someone with no individual limit, no group limit and no seat-type default has no personal spend limit. The organization limit and any pooled budget still apply to them, so check those two.

**How does the member get more?**
Claude Enterprise notifies members as they approach their limit. Once they reach it, they can send a spend limit increase request, which comes to you as Owner or Primary Owner.

**Spending is a little above the limit.**
This can happen, since usage may go slightly over a limit before it pauses.